# How Claude Code Remote Control connects and what it stores

Remote Control links claude.ai/code and the Claude apps for iOS and Android to a Claude Code session on your own computer.

## Direction of traffic

All network requests from the local session are outbound HTTPS, and no inbound port is ever opened on your machine. At startup the session registers with the Anthropic API and begins polling for work. When a browser or phone joins, the server relays messages between that client and the local session over a streaming connection.

## Protection in transit

Those messages pass through the Anthropic API over TLS, which is the transport security that any Claude Code session uses. Several short-lived credentials secure the connection. Each serves one purpose and expires on its own schedule.

## What is stored where

Execution and filesystem access remain on your machine. The session transcript is stored on Anthropic servers while Remote Control is connected, and it includes your messages, Claude's responses, and tool activity. Storing it keeps the conversation in sync across your devices and allows the session to reconnect after a network drop. Retention of stored transcripts follows the Data usage policy.

## Who can enable it

Remote Control is offered on Pro, Max, Ultra, Team, and Enterprise plans, and API keys are not supported. Two organization configurations affect availability:

| Organization configuration | Remote Control |
| --- | --- |
| Zero Data Retention enabled | Can't be enabled |
| HIPAA configuration applied | Can be enabled once the organization has the unified HIPAA configuration |

The `disableRemoteControl` setting turns Remote Control off.